# Code review: a `values.yaml` change for the MCP tunnel Helm chart

A pull request changes a Claude Enterprise MCP tunnel stack installed with Helm. It allows a new address range for `mcp-proxy`, the component that connects to MCP servers, and changes the rollout strategy because the install must run at the tunnel client limit.

```yaml
gateway:
  config:
    routes:
      tickets: http://tickets.example.internal:8080
    upstream:
      allowed_ips:
        - 100.64.12.0/22
gateway:
  strategy:
    type: RollingUpdate
    rollingUpdate: {maxSurge: 0, maxUnavailable: 1}
```

**Blocking: `gateway` appears twice.** Helm keeps only the last block of a repeated key and warns about nothing, so the first block would be dropped. Move `strategy` under the existing `gateway` key. To see every value that the chart offers, run `helm show values` with the chart address.

**Blocking: the address list is incomplete.** A narrow range is right, but `allowed_ips` replaces the default ranges. The other servers in this cluster use `10.0.0.0/8`, so list it too.

**Please acknowledge the risk.** This strategy stops an old pod before starting a new one. With one replica, the cluster has no connection during the rollout, and it remains down if the new pod can't connect.

```yaml
gateway:
  config:
    routes:
      tickets: http://tickets.example.internal:8080
    upstream:
      allowed_ips:
        - 10.0.0.0/8
        - 100.64.12.0/22
  strategy:
    type: RollingUpdate
    rollingUpdate: {maxSurge: 0, maxUnavailable: 1}
```

**For the follow-up.** The author plans to add a first entry to `networkPolicy.egress.mcpServers`, the egress policy's list of MCP servers. While empty, that list allows all pods in the release's namespace. One entry ends the allowance, so the follow-up must name every routed server, including those in the same namespace.

Once this merges, apply the change to the running install.